So that macOS doesn't ask for screen capture approval again after every update of the agent helper, Claude Desktop on third-party (3P) has a second helper location that an update leaves unchanged. The agent helper is the signed binary behind chats, tasks, and Code sessions, and a Code session on a Mac can launch a copy of it from this location:

```
~/Library/Application Support/Claude-3p/claude-code-fixed/<a or b>/claude.app/Contents/MacOS/claude
```

The folder that contains the copy is named `claude-code-fixed`.